**Is there a parameter that controls how often Claude posts a status note while it works through tools?**

The way to ask for more is the system prompt. Those status notes are progress updates, and you get more of them by stating when you want one, for example before the first tool call and again at the end. The `thinking.display` value `"updates"` (beta, Messages API only) fills in the text of the updates so that your app can show it. Here is a Python SDK request for Claude Opus 5.5, where `tools` and `messages` are your own lists:

```python
response = client.beta.messages.create(
    model="claude-opus-5-5",
    max_tokens=16000,
    thinking={"type": "adaptive", "display": "updates"},
    betas=["thinking-display-updates-2026-08-18"],
    system="Give a short progress note before your first tool call and at the end.",
    tools=tools,
    messages=messages,
)
```

Claude Opus 5.5 can still skip an update or write a brief remark as a text block, so handle both.